Half a sentence and a blinking cursor stay on screen in a screenwriting assistant whenever a turn fails partway. The app, built on Claude Managed Agents, ends its typing state only when the finished message arrives. The developer's patch is a 30-second timeout.

A better signal exists for event deltas (beta, header `managed-agents-2026-04-01`), the live previews of reply text. If a turn errors or is interrupted, the buffered `agent.message` might never arrive, but `span.model_request_end` still does. On that event, close any preview that its buffered event has not reconciled, because no more deltas are coming for it.

In Python, where `previews` maps event IDs to unreconciled previews and `close_preview` is the app's own function:

```python
if event.type == "span.model_request_end":
    for event_id in list(previews):
        close_preview(event_id)
        del previews[event_id]
```